**The developer's session on a Claude apps gateway**

A Claude apps gateway is a service that an organization hosts between its developers' Claude Code clients and its model provider, which is called the upstream. For the developer, connecting takes one browser sign-in from their own laptop with a corporate work account. A claude.ai account, an API key, and a subscription are all unnecessary, because model requests travel through the gateway and use the organization's upstream credential. The laptop must run Claude Code v2.1.195 or later.

The connection begins with configuration on the developer's machine. Three keys are added to the managed settings file: `forceLoginMethod`, `forceLoginGatewayUrl`, and `parentSettingsBehavior`. The URL key takes the value of `public_url` from the gateway's own config.

```json
{
  "forceLoginMethod": "gateway",
  "forceLoginGatewayUrl": "https://claude-gateway.internal.example.com",
  "parentSettingsBehavior": "merge"
}
```

With the file in place, the developer runs `/login` in a Claude Code session, presses Enter on the **Cloud gateway** screen, and completes the sign-in in a browser.

Signing in has three effects. The model picker lists the models in the developer's `availableModels` allowlist. Managed settings, the policy that the gateway selects for the developer's identity provider (IdP) group, apply at startup and refresh hourly. Telemetry routes to the organization's collector.

Session lifetime is set by `ttl_hours` in the `session` block of `gateway.yaml`. Developers don't sign in again at each expiry, because the session refreshes silently beforehand. Deprovisioning changes that: once a user has been removed in the IdP and a refresh fails, Claude Code prompts the developer to log in again.